**Knowing the steps before you start**

Arjun has thirty minutes between meetings and a finished Claude plugin for lab inventory on GitHub. He wants to know what the submission form will ask so he isn't caught off guard halfway through.

In the developer portal for Anthropic's directory at claude.ai/directory/manage, he selects **Submit new**, and when asked **What would you like to submit?** he picks **Plugin bundle**. Five steps follow:

1. **Source**: enter the repository and validate the plugin.
2. **Listing details**: see how the plugin appears in the directory.
3. **Data handling**: answer questions about the data the plugin touches.
4. **Compliance**: check the contact email and select the acknowledgements.
5. **Review and submit**: confirm the details and choose how new versions arrive.

He finishes by selecting **Submit for review**.